**How the bridge avoids sending rejected fields**

A request to Claude fails with a hard error when it contains a field that the model rejects. `ClaudeForFoundationModels`, the beta Swift bridge from Apple's Foundation Models framework to Claude, therefore has to know what a model takes before it picks the fields for a request. The information covers five areas: image input, structured output, adaptive thinking, effort levels and sampling parameters. It comes from the capabilities that every `ClaudeModel` value declares, which the built-in constants supply and which you state yourself for an ID that isn't compiled in.